One page or the full list? Ruby developers reading organization members from the Claude Admin API pick between the two by the method they call on the result. A quick look at a single page needs only `.data`. Covering the whole Anthropic organization calls for `.auto_paging_each`, which fetches the later pages as it iterates. Either way the request is the same, in SDK releases from August 26, 2026 on:

```ruby
client.beta.organization.users.list(limit: 10).auto_paging_each do |user|
  # runs for each member, across pages
end
```